**The `->raw` accessor: one array in, HTTP response out**

`->raw` is how the Claude API PHP SDK exposes the HTTP response of a call; a `withRawResponse()` method doesn't exist in this SDK. Methods reached through it don't take named arguments. They take a single array with the usual camelCase keys, for example `'maxTokens'`. The beta namespace has the same accessor, `$client->beta->messages->raw`, where `'betas'` is one of the array keys.

```php
$response = $client->messages->raw->create([
    'model' => 'claude-opus-5-6',
    'maxTokens' => 1024,
    'messages' => [['role' => 'user', 'content' => 'Hello']],
]);
```